**Confirming a Skill identifier instead of guessing it**

Is the spreadsheet Skill called `excel` or `xlsx`? A developer working with Agent Skills, which extend Claude with task-specific expertise, can ask the Claude API directly. Requesting the Anthropic-managed set brings back `pptx`, `xlsx`, `docx` and `pdf`, which settles the question in favor of `xlsx`. That lookup goes through the Skills API. Python SDK users make it by calling the list method on a configured client and passing `"anthropic"` as `source`:

```python
client.skills.list(source="anthropic")
```